Claude Security, as described for "Claude for Security Leaders: Cyber 101 Virtual Workshop with Tenex," handles a vulnerability in three steps. It finds the vulnerability, checks that the vulnerability is real, and tracks it until it is fixed. The workshop, run by Anthropic and its partner Tenex, shows attendees this sequence and adds a demo of the Claude Security plugin.